Finding the right addressee for a DMCA takedown means looking up the service provider's designated DMCA agent at `https://www.copyright.gov/dmca-directory/`, the Copyright Office's DMCA Designated Agent Directory. That agent's name follows the sender's address block and the date. Next comes the line "Re: Notice of Copyright Infringement pursuant to 17 U.S.C. §512(c)", then the six elements the statute requires, each numbered or clearly separated, and finally a line for the signature. This layout is prescribed by the takedown skill in the ip-legal plugin of Anthropic's claude-for-legal repository.